Will a product shipped in spring 2027 still have its model that summer? If the model is the one Anthropic released on October 7, 2026 for classification, extraction, and routing at high volume, it will not be retired in that period, because retirement cannot come before October 7, 2027. That model is Claude Haiku 5.5 (`claude-haiku-5-5`), whose status is Active (latest).